**Q: Both `inputRequests` and `requestState` are marked optional. So an `InputRequiredResult` with neither is valid?**

It isn't. Each field is individually optional, but the MCP 2026-07-28 specification says servers MUST include at least one of `inputRequests` or `requestState` in every `InputRequiredResult`, the response that tells a client additional input is needed. `inputRequests` is the map of requests the client must fulfill, and `requestState` is the opaque string the client echoes back on retry. A server may send either one alone or both together. This response carries only `requestState` and meets the rule:

```json
{
  "jsonrpc": "2.0",
  "id": 1,
  "result": {
    "resultType": "input_required",
    "requestState": "AEAD-protected blob"
  }
}
```

A result containing only `"resultType": "input_required"` violates the requirement.